The Argo CD Application is the object that deploys one install of a Claude Enterprise MCP tunnel stack. Name it after the install, and set its destination to the namespace that has the same name. The chart's values go under `helm.valuesObject` in the Application's `source` block, after which you sync. Be careful with an Application that already belongs to a running tunnel stack, because reusing it replaces that stack.